`scope` is the optional body parameter that sets an environment's visibility in the Claude API's beta Create Environment call (`POST /v1/environments`). The value `"organization"` makes the environment visible to all accounts, while `"account"` restricts it to the owning account. When `scope` is not specified, the default depends on the organization type. API organizations support `"organization"` only, and a request from one with `"account"` is rejected.

```json
{"name": "python-data-analysis", "scope": "organization"}
```